**Egress from our self-hosted Claude Managed Agents hosts is locked down. For SSO signing keys, what are my options?**

There are two. The first is to let the server fetch the keys. It contacts the host in `issuer_url` and also the `jwks_uri` host that the issuer's OpenID Connect discovery document names, so your outbound rules must admit both.

The second is to supply the keys yourself. Set `jwks_file` in the `auth.issuers` entry to the path of a JSON Web Key Set file. The server reads the signing keys from that file and never contacts the issuer.

```yaml
# inside one auth.issuers entry
jwks_file: /etc/cma/corp-jwks.json
```

The field has no default, so an entry without it uses the fetching approach.